**`Ctrl+_` and `Ctrl+Shift+-` in the Claude Code prompt**

`Ctrl+_` is the undo shortcut for the input field of an interactive Claude Code session, and `Ctrl+Shift+-` does the same thing. Either one undoes the last input edit. Two things are restored: the previous input text and the previous cursor position. As with other Claude Code keyboard shortcuts, behavior may vary by platform and terminal.